# What Claude's data exports for organizations leave out

A Claude organization can produce two kinds of export. The organization export, run by the Primary Owner of a Team or Enterprise plan, holds conversation data and user data for the organization. The personal export, which becomes available when an Owner or Primary Owner turns on "Allow members to export their own data," is run by an individual member. Each has defined gaps.

**Generated documents.** When Claude creates a Word, Excel, PowerPoint, or PDF file, that file is not part of the organization export. There are two other ways to obtain it. A user can download it from the chat for as long as it remains available, and an Enterprise organization that uses the Compliance API may also be able to retrieve it.

**Attestation data.** Security center attestation data is likewise absent from the organization export.

**Deleted content.** An export cannot bring back what was removed before it began. Messages, files, and projects that have been deleted from the account are missing from any export initiated after the deletion. The rule is the same whether an individual user deleted the item by hand or enterprise retention settings removed it.

**Limits of the personal export.** A member's export is narrower in scope than the organization's. It covers the chats belonging to that one user and nobody else's. The contents of uploaded files are also left out, so a member who uploaded a document to a chat won't find that document's contents in the export.